More than 300 billers, spread all over India, is the search coverage that one Claude marketplace listing claims for its bill-checking plugin. The listing's wording is "Search works across 300+ billers all over India." Billers here are the companies that issue household bills for electricity, water, piped gas, mobile postpaid and broadband service. The plugin that this figure describes is MyBills AI.